Copying a working request, a developer at a brewery recipe-planning service reaches the header that carries a project ID. Her newest client, a small taproom, has no such ID, and she considers filling in a dummy value.

The header should be removed. The taproom doesn't use Enterprise Frontier Safeguards (EFS), which keeps retained prompts and responses in customer-controlled storage. On Amazon Bedrock, a request for an end customer without EFS carries one identifier, the user profile ID that identifies the customer to Anthropic, and names no project. With the Anthropic Python SDK:

```python
from anthropic import AnthropicBedrock

client = AnthropicBedrock(aws_region="us-east-1")

message = client.messages.create(
    model="us.anthropic.claude-fable-5-2",
    max_tokens=128,
    messages=[{"role": "user", "content": "Suggest hops for a pale ale"}],
    user_profile_id="uprof_011CZkZCu8hGbp5mYRQgUmz9",
)
```

If the request is retained, Amazon stores and reviews it. Because this is a Claude Fable model, the account's retention mode must already be set to `aws_review` in `us-east-1`.